Tomás runs a one-person translation tool built on the Claude API. Reviewing his card statement, he finds three payments to Anthropic in one month, although he remembers clicking to buy only once. His accountant wants a document for each line, and Tomás has started typing them up by hand in a spreadsheet.

He can stop doing that. His organization uses prepaid billing, meaning it buys usage credits, and Anthropic issues a credit purchase receipt for every such purchase. That includes purchases made automatically by auto-reload, which explains the two payments he didn't make manually. Each of the three purchases has its own receipt. Tomás can find them by searching his registered billing email inbox for the subject line "Your receipt from Anthropic" and pass all three to his accountant.